**Q: The Rootly connector sits in Claude's marketplace, so I'm assuming it only works with Claude. Correct?**

No, it isn't limited to Claude. The Rootly listing in the Claude marketplace says the Rootly MCP server gives MCP clients access to the Rootly incident management platform, and it names four of them: Claude, Cursor, Windsurf and Gemini, followed by "and others." An MCP client is the application that connects to the server and uses its tools. Claude is one such client among several, so someone working in Cursor or Windsurf is covered by the same description as someone working in Claude.